One change goes onto the old release before you move self-hosted Claude Managed Agents on Kubernetes from 0.17.0 or earlier to 0.20.0. It protects session files, which those versions can remove while they are still needed whenever `dispatcher.retentionDays` is more than `0`. Change that setting to `0` and roll it out first, using Argo CD or a comparable tool if that is how you deploy. Paused agents add a condition: don't raise the setting until their sessions have run once more.